**Q: Our sprints always run long, and we just roll the leftovers into the next one without thinking much about it. Does the /sprint-planning skill have advice for that?**

It has two tips that apply. The `/sprint-planning` skill in Anthropic's product-management plugin (anthropics/knowledge-work-plugins) advises identifying stretch items so the team knows what to cut if things take longer than expected. In the skill's backlog template, stretch work is marked P2. The second tip is to "Carry over honestly": if something didn't ship, understand why before re-committing to it. Carryover, the unfinished work from the last sprint, is also one of the inputs the skill asks about when planning.